**Why is `authToken` empty on my PHP client, and why one log line per page view?**

*Both `ANTHROPIC_API_KEY` and `ANTHROPIC_AUTH_TOKEN` are exported on our web server, and we construct the client with no arguments.*

Both symptoms come from having the two variables set. In the Anthropic PHP SDK release for Claude API version `2026-10-21`, a client built without a credential sends the key in that situation and leaves its `authToken` property empty.

The first such client also writes this through `error_log()`:

```text
Anthropic: ANTHROPIC_API_KEY and ANTHROPIC_AUTH_TOKEN are both set. Using ANTHROPIC_API_KEY.
```

The message appears once for each process, and on a web server that works out to once for each request. Unset whichever variable you don't use and the warning stops. If you meant to authenticate with the token, remove `ANTHROPIC_API_KEY`.